# Questions and answers: Purview labels and the Claude Compliance API

**When did the Compliance API start showing Microsoft Purview sensitivity labels?**
Anthropic announced the capability in the Claude changelog on Dec 9, 2026, under the title "Compliance API now shows Microsoft Purview sensitivity labels in beta". A sensitivity label is a marking that a file carries, with Confidential as one example.

**Can every Claude customer use it?**
The announcement covers eligible Claude Enterprise organizations, and it describes the feature as a beta. Those organizations can get the labels of uploaded files through the Compliance API.

**Is there a setting that enables it?**
No. Anthropic says that there is nothing to turn on.

**Does the organization need to configure Microsoft Purview first?**
Purview needs no setup for this beta. Each uploaded file is itself the origin of its label, which is why Anthropic says that nothing has to be set up there.

**Which endpoints can return labels for a file that was uploaded to a chat?**
Two endpoints can do so in the beta: the file metadata endpoint and the chat messages endpoint. They come in addition to the Activity Feed, where upload events can carry label information.

**What should a developer look for in the JSON?**
The relevant field in Compliance API JSON is `purview_sensitivity_labels`. The changelog's illustration highlights this field and shows it holding a label ID.